**HTTP 400 and 409 errors for external key configs**

HTTP status 409 goes with one of the error codes defined for the Claude API's External Keys endpoints, `external_key_changed`. Status 400 goes with the other three: `external_key_validation_timed_out`, `external_key_validation_failed` and `external_key_in_workspace_policy`. Since those three share a status, the `error_code` value is what tells them apart. These four codes make up the set that the External Keys endpoints define.